Data separation in the Message Batches API works at two levels. At the Workspace level, a batch and its results are isolated to the Workspace that created them, reachable only by API requests in that Workspace or by users allowed to view Workspace batches in the Console. At the request level, each request inside a batch is processed independently, and no data leaks from one request to another.